**Q: We use several Claude Enterprise products. I assume inline policy enforcement means deploying a separate agent and integration for each one?**

That is not how inference hooks works, according to Anthropic. The company describes the feature, its inline data loss prevention for Claude Enterprise, as a single enforcement layer that covers every Claude Enterprise surface without separate integration work or an agent per product. Chat, Claude Code and Claude Cowork are among the surfaces it names. One layer sends prompts and tool call responses to the organization's server for an allow-or-block decision before they reach Claude. Anthropic made this claim in its August 5, 2026 announcement, when inference hooks became available in beta.